**Troubleshooting: missing controls in the merged Claude Cowork and chat experience**

These entries apply to the new Claude experience, where Cowork and chat are one conversation. It is rolling out gradually on Pro, Max, and Ultra plans on web, desktop, and mobile, and is available to Team and Enterprise plans where Chat and Cowork unified is turned on. On Pro, Max, or Ultra, a message box that still shows "Chat" and "Cowork" options means the account doesn't have it yet.

**Symptom: the web search toggle is gone.**
This is expected. No toggle exists in the new experience, and nothing has to be switched on. Claude runs a web search whenever one would help with the request.

**Symptom: Research can't be found.**
Research is still available, and there are two ways to start it. Type `/deep-research`, or click the "+" button below the chat input and then choose "Research."

**Symptom: Add from GitHub doesn't work.**
This is a current limitation. The new experience doesn't support Add from GitHub.

**Symptom: there is no way to branch from an earlier message.**
Branching a conversation from an earlier point is another current limitation and isn't available in the new experience.

**Symptom: searching for an old Cowork task returns nothing.**
The task has carried over, but search leaves out older Cowork tasks. What search does cover is your chats and your new conversations. To reach the older task, look for its name in Recents, where chats and tasks are listed together. People who have the new look can find such tasks in Library.

Switching back is not a workaround on Pro, Max, and Ultra plans. Once an account on one of those plans has the new experience, it can't return to separate "Chat" and "Cowork" options.